**`prompt_id` and its aliases**

`prompt_id` identifies the eval case on a `results.jsonl` row in the `/claude-api hillclimb` workflow for Claude-powered apps. The report adapter also accepts it spelled `id` or `case_id`. That tolerance does not extend to performance keys, which are read by exact name:

```json
"latency_s": 12.4,
"tool_calls": 2, "web_searches": 1,
"usage": {"input_tokens": 1200, "output_tokens": 480}
```